Priya runs trust and safety at a company that builds a writing assistant on the Claude API. She has a message ID that Anthropic flagged for her organization, and she wants to see what was asked and what came back without digging through her own application logs.

The call for this is Get Review Item, a beta endpoint in the Compliance API of the Claude API. `GET /v1/compliance/review/items/{item_id}` returns a message that Anthropic flagged for your organization to review, and the result includes both the request and the response.

```bash
curl https://api.anthropic.com/v1/compliance/review/items/$ITEM_ID \
    -H 'anthropic-version: 2026-10-21' \
    -H "Authorization: Bearer $ANTHROPIC_API_KEY"
```

Priya sets `ITEM_ID` to the flagged message's ID. The endpoint serves flagged messages only: a message that isn't flagged returns a 404, so it doesn't work as a general lookup for past traffic.